The Enterprise Frontier Safeguards (EFS) terms decide whether a new internal organization, created for staff use of Claude, inherits a retention policy. If the organization carrying customers' traffic has Legacy zero data retention (Legacy ZDR) for the whole organization, Legacy ZDR is copied only when you accept the EFS terms before creating the internal organization. EFS is in beta, and creating the organization forms a link that can't be undone.